**How far a change reaches under the prefix check**

The prefix check on Claude Platform models with preserved thinking treats as invalid only the thinking blocks that already follow a change. Thinking before the change stays valid, and so does thinking that Claude produces afterward. Editing turn 2's message invalidates existing thinking from turn 2 onward. Changing `system` or `tools` invalidates all existing thinking. Appending a message at the end of the conversation invalidates nothing.